**When to involve IT over a missing Claude Console login email**

Email security settings sometimes have to be adjusted before a Claude Console login email can be received, and an IT department may need to make that change. If you clicked "Continue with email" at the Console and the message with the login link hasn't arrived, consider what kind of address you used. Contacting IT may be necessary for people on business, government, or .edu email.